A status code and a short error code are all that the exception needs to say when unlinking a user fails in Python under signing in with Claude (beta). Leaving out the rest keeps the response body from reaching logs. Given an `httpx` `response`:

```python
if not response.is_success:
    # Report the error code only, to keep the response body out of logs
    try:
        error = response.json().get("error")
    except ValueError:
        error = None
    code = error if isinstance(error, str) else ""
    raise RuntimeError(f"Revoke failed: {response.status_code} {code}")
```

Catching `ValueError` covers a non-JSON body, and a non-string `error` becomes an empty code. This pattern follows a POST to the revocation endpoint, `https://auth.claude.com/v1/oauth/revoke`.